**A configuration warning from an old key spelling in Claude Desktop**

A configuration warning tied to the end-user attribution setting started being recorded in Claude Desktop v1.25927.0, released on 2026-08-04. Its cause was the lowercase-u spelling `enduserAttribution`, which that release continued to accept while correcting the name. The spelling to put in a managed configuration from that version on is `endUserAttribution`.